Debugging a conversation sometimes calls for seeing thinking summaries on one turn and hiding them on the next. The Claude Messages API allows that, through a setting that touches only the text inside thinking blocks: the `display` field of the `thinking` object. Flipping it leaves Claude's generation, the billing and the signature as they were. The debugging code should also expect responses with no thinking block, which is the result whenever Claude skips thinking, regardless of what `display` says.